**Q: Can advisors use Claude directly in Excel or Google Sheets?**

Both are covered, through separate products that Anthropic presents to financial advisors. Claude for Microsoft 365 works inside Excel, where an advisor can pull custodian and portfolio data into a review, update plan assumptions without breaking formulas, and build proposal or cash-flow models from scratch. It supports PowerPoint, Word and Outlook as well. Claude for Google Workspace is reached through a side bar in Google Docs, Sheets and Slides. There it can bring in account history, live numbers and data directly from the firm's sources.